"I passed the feature list in, so why does the copy contradict it?" asks Mei, a junior developer adapting the Claude Cookbook's orchestrator-workers tutorial (December 19, 2024, Python), in which an orchestrator LLM plans subtasks and worker LLMs write them.

The tutorial's sample run supplied this argument:

```python
context={
    "target_audience": "environmentally conscious millennials",
    "key_features": ["plastic-free", "insulated", "lifetime warranty"],
},
```

Even with "plastic-free" listed, the lifestyle worker described a recycled-plastic bottle, and the technical worker specified a recycled polypropylene cap. The code hands the context to its prompt-formatting helper:

```python
worker_input = self._format_prompt(
    self.worker_prompt,
    original_task=task,
    task_type=task_info["type"],
    task_description=task_info["description"],
    **context,
)
```

The example's templates, however, contain no `{key_features}` or `{target_audience}` placeholder. The orchestrator template has only `{task}`, and the worker template has `{original_task}`, `{task_type}` and `{task_description}`. Mei should check that her own templates contain a placeholder for every context value that the prompts need.